When a Terraform configuration needs to know when a User joined an Anthropic RBAC Group, it can read `created_at`, an RFC 3339 timestamp of the moment the User was added. The User's email is available as `email`, and the User's ID as `id`. All three are read-only Strings, and they belong to the `anthropic_rbac_group_member` resource of the Anthropic Terraform provider, currently in public beta.